A product lead is choosing a language model to explain legal documents to people with no legal training, and he fears summaries that are either inaccurate or unreadable. Adalat AI, an Indian legal-tech nonprofit, faced that choice and evaluated multiple models before selecting Claude Sonnet 4.5 and Haiku 4.5. Its CTO, Arghya Bhattacharya, said in Anthropic's case study: "Claude consistently produced summaries that were both faithful to the source and genuinely readable for non-lawyers." Other models, he said, "either oversimplified, losing critical nuance, or reproduced the complexity without making it accessible." The case study adds a further reason for picking those two models: their disciplined reasoning, staying within the document without speculating or providing legal advice, was noticeably stronger than alternatives.